A commercial greenhouse bills irrigation and lighting to separate budgets, so the developer of its climate agent wants to count how many outside tool calls went to each controller's server. Her first idea is to guess the server from the tool's wording.

No guessing is needed with the beta MCP connector in Claude Managed Agents, which links agents to Model Context Protocol (MCP) servers. The `name` given to a server in `mcp_servers` is surfaced on MCP tool events in the session event stream, so she can group events by it. She picks `irrigation` and `lighting`. A name is 1–255 characters long and must be unique within the agent. It is also the link to the server's toolset, whose `mcp_server_name` has to repeat it:

```json
{"type": "mcp_toolset", "mcp_server_name": "irrigation"}
```